Programmatic tool calling, the Claude API feature for calling your tools from Claude's code in a code execution container, works with these models:

- Fable: `claude-fable-5-2`, `claude-fable-5-1`, `claude-fable-5`
- Mythos: `claude-mythos-5-2`, `claude-mythos-5-1`, `claude-mythos-5`, `claude-mythos-preview`
- Opus: `claude-opus-5-6`, `claude-opus-5-5`, `claude-opus-5`, `claude-opus-4-8`, `claude-opus-4-7`, `claude-opus-4-6`, `claude-opus-4-5-20251101`
- Sonnet: `claude-sonnet-5-6`, `claude-sonnet-5-5`, `claude-sonnet-5`, `claude-sonnet-4-6`
- Haiku: `claude-haiku-5-5`

It also requires code execution tool version `code_execution_20260120` or later.